**Is there a Terraform read that tells me whether Claude is actually on in a Slack channel before I remove it from Claude Tag?**

Yes. Use the `anthropic_beta_claude_tag_slack_channel` data source with this argument, then read `settings.enabled`:

```hcl
include_inherited = true
```

The argument makes the data source return the settings that apply after inheritance in place of the stored ones. That matters because a channel that stores no `enabled` value inherits one, and Claude is on when no settings level sets it.

If Claude is on, removal normally fails with `slack_channel_enabled` until you apply `enabled = false`. The exception is a restricted compliance configuration, where removal works with Claude on and you shouldn't change `enabled`. The Claude Tag API is in beta for Claude Enterprise organizations only.